**Q: We're on Claude Platform on AWS. How do we create a Managed Agents agent there with AWS credentials?**

POST to the regional AWS host and sign the request with SigV4 (AWS Signature Version 4). The Create Agent endpoint is in beta, so `anthropic-beta: managed-agents-2026-04-01` is required here too.

```bash
curl https://aws-external-anthropic.$AWS_REGION.api.aws/v1/agents \
    -H 'Content-Type: application/json' \
    -H 'anthropic-version: 2026-10-21' \
    -H 'anthropic-beta: managed-agents-2026-04-01' \
    --aws-sigv4 "aws:amz:$AWS_REGION:aws-external-anthropic" \
    --user "$AWS_ACCESS_KEY_ID:$AWS_SECRET_ACCESS_KEY" \
    -H "x-amz-security-token: $AWS_SESSION_TOKEN" \
    -H "anthropic-workspace-id: $ANTHROPIC_AWS_WORKSPACE_ID" \
    -d '{"model": "claude-opus-5-5", "name": "My First Agent", "tools": [{"type": "agent_toolset_20260401"}]}'
```

The access key ID and secret go in `--user`, and the session token goes in `x-amz-security-token`. The workspace is named in the `anthropic-workspace-id` header, and `$AWS_REGION` appears in both the URL and the signing string.